Dmitri maintains a test pipeline, and a job that waits for keyboard input is useless to him there. The agent he wants to test stops to ask a person about risky transactions.

The Claude Cookbook's MongoDB Atlas fraud-review agent on Claude Managed Agents supports both attended and unattended runs. The Python application opens the session's event stream, sends the queue of pending transactions, and drives the cookbook's loop function:

```python
def run_gate_loop(stream, send, *, handlers, resolver) -> dict:
```

The loop services data-tool calls automatically from `HANDLERS`, a dict that maps tool names to host-side functions. An `escalate` call pauses for a human and goes to `resolver`.

With `AUTO_APPROVE` set, for example in CI, the gate resolves deterministically. It agrees with the agent except on the seeded structuring case, `txn-review-struct`, where it overrides the recommendation so that a differing human verdict is visible. Without `AUTO_APPROVE`, the reviewer is prompted inline to approve or reject.